A shell script on a ski resort's operations server fetches the list of Claude Managed Agents sessions with raw HTTP and no SDK. It always prints the same first batch, and adding a page number to the URL was the author's next idea.

Most Managed Agents list endpoints page with a cursor, an opaque value that the server hands back. The `limit` query parameter caps the items per page:

```
GET /v1/sessions?limit=20
anthropic-version: 2026-10-21
anthropic-beta: managed-agents-2026-04-01
x-api-key: <key>
```

The response includes `next_page`. The script sends that value as the `page` query parameter of the following request:

```
GET /v1/sessions?limit=20&page=<next_page value>
```

It repeats this step until `next_page` is `null`, which means there are no more results. Some Claude API endpoints, including Message Batches and Models, use `after_id`/`before_id` instead, so the endpoint's reference page is worth checking before the loop is reused.